**Q: `gcloud` login done, project and workspace set, and `ant auth status` still shows something other than `Google Cloud`. What now?**

Hunt for a setting with higher priority. On Claude Models on Google Cloud (Anthropic managed), the `ant` CLI lets several Anthropic credential sources outrank the Google Cloud configuration, and any one of them is enough. Clear these three variables:

```bash
unset ANTHROPIC_API_KEY ANTHROPIC_AUTH_TOKEN ANTHROPIC_PROFILE
```

Next, drop `--profile`, `--api-key-stdin` and `--auth-token-stdin` from your commands, since each of those flags wins as well. Anthropic's Workload Identity Federation variables, such as `ANTHROPIC_FEDERATION_RULE_ID`, take priority in the same way and need unsetting too. Run `ant auth status` again afterward. Should it still look wrong, check the version: use 1.43.0 or later, as releases before 1.39.0 ignore the Google Cloud settings.